**Q: Does it matter whose API my MCP server talks to when I submit it to Anthropic's connector directory? I was thinking of wrapping another company's service.**

It matters. Anthropic checks API ownership as part of its review. Your MCP server must call your own first-party APIs, or APIs that you legitimately proxy. Wrapping someone else's service therefore qualifies only if you legitimately proxy that API.

The domain matters too: the MCP server domain should match your service. If your product lives on one domain, host the MCP server so that its domain corresponds to that product and not to an unrelated one.